**Troubleshooting: grouped cost rows don't add up to the total**

*Applies to:* `GET /v1/organizations/analytics/cost` (Get Cost By Dimension) on the Claude API. The endpoint is in beta, requires `anthropic-beta: analytics-usage-cost-2026-08-24` and a `read:analytics` or Admin API key, and is unavailable to organizations with HIPAA readiness enabled.

**Team rows sum to more than the organization spent.** Grouping by `rbac_group_id` splits cost by RBAC group (team) using any-membership semantics. A user who belongs to three groups adds their full usage to all three rows, so named-group rows overlap. The single row with a null `rbac_group_id` covers users who were in no group on that UTC day. To get the true org total, repeat the query with no `group_by[]`.

**Per-person Claude Tag rows sum to less than the Claude Tag total.** Claude Tag is Claude in Slack. The dimension `claude_tag_user_id` holds a Slack user ID such as `U0123ABCDEF`, not a claude.ai user ID. It is null for usage that isn't Claude Tag, and also for Claude Tag usage with no single attributed user, such as `monitoring` usage and `proactive` usage that Claude initiated. This dimension cannot be combined with `group_by[]=rbac_group_id` or the `rbac_group_ids[]` filter.

**The same query gave a different figure yesterday.** Look at `data_refreshed_at`, the timestamp of the export that served the response. Data past that point is incomplete, so set `ending_at` to that value or earlier for stable results. Refreshes typically happen every 4 hours. Late events and reconciliation can revise values until about 7 days after the end of the calendar month of the usage; October 1 figures can move until about November 7.

**`data` is empty and `data_refreshed_at` is null.** No export covers any part of the requested range yet.